Omar reviews several supplier agreements a week for a manufacturing company. Each new review with Claude starts the same way: he uploads the playbook again and retypes his standing instructions about how he wants clauses assessed.

Saving the working folder as a project removes that repetition. In the Claude desktop app, Omar puts the contract and the playbook in one folder, clicks **+ Add folder**, selects it, and saves it as a project. The playbook, instructions and memory then stay attached, so nothing has to be re-uploaded when the next contract arrives.

Claude Cowork works with the folder in the usual way: it reads the files from there and writes the clause table and the redlined draft back to it.